Task 4's chart-type guide, part of the initiating-coverage skill in `anthropics/financial-services`, assigns four further chart forms to specific uses. Horizontal bar charts serve the valuation football field and peer rankings. Waterfall charts serve revenue bridges, margin analysis and the DCF build-up. Scatter or bubble charts serve growth vs. valuation and competitive positioning. A 2×2 matrix serves competitive positioning and product portfolio.